**A shared helper that serves two APIs**

A helper function that builds request bodies for both the Messages API and Claude Managed Agents cannot write the inference geography the same way for each. For a Messages API request, the setting is written at the top level of the body. For a managed agent, it is written one level down, as a sibling of the model's `id`, and the top level is never the right place. The field has the same name in both, `inference_geo`; the Managed Agents form is `"model": {"id": "claude-opus-5-6", "inference_geo": "us"}`.